**Migration guide (Claude Agent SDK)**

The Migration guide in the Claude Agent SDK docs explains how to move from the Claude Code SDK packages to the Agent SDK. Its audience is developers whose existing code depends on those packages. The destination, the Agent SDK, is a library for Python and TypeScript that runs the Claude Code binary in a process the developer operates, with Claude Code capabilities such as built-in tools, permissions, sessions, and hooks.